Support staff at a moving company want a debug console that shows everything Claude returns, both the sentences and the lookups it requests. The Go backend must also turn each request's arguments into typed values.

A response in the Anthropic Go SDK can mix `anthropic.TextBlock` content with `anthropic.ToolUseBlock` content, which represents a tool call. A type switch on `block.AsAny()` separates them, and a call can be shown by its name and marshaled input:

```go
for _, block := range message.Content {
	switch block := block.AsAny().(type) {
	case anthropic.TextBlock:
		println(block.Text)
	case anthropic.ToolUseBlock:
		inputJSON, _ := json.Marshal(block.Input)
		println(block.Name + ": " + string(inputJSON))
	}
}
```

To run the tool, the backend parses the raw arguments into a struct. Below, `variant` is the `anthropic.ToolUseBlock` from such a switch:

```go
var input struct {
	Location string `json:"location"`
}
err := json.Unmarshal([]byte(variant.JSON.Input.Raw()), &input)
```